The superintendent of a rural US school district has heard that a few teachers are curious about AI help, and she wants every teacher in the district to have access. Her budget has little room for new software, so cost is her first question.

Anthropic announced that Claude for Teachers is now available to US K-12 schools and districts through a free Enterprise offering. Enterprise is the account type, and it lets a school or a district bring Claude for Teachers to every teacher. The condition on the price is that it is free for qualifying organizations, so her district would have to qualify. Anthropic's announcement shows a district application form used to verify a school district for Claude for Teachers.